Banks sometimes cut off Claude's access to accounts that a person has linked. In Personal Finance, the account-linking beta on Claude's Pro, Max and Ultra plans in the US, the sign of this is either "Claude's access to this bank has ended" or "Sign-in expired" on the bank's entry. Access returns once you authenticate with the bank login used for the original link; afterward the message "Claude can read [bank] again" appears and your dashboard stays as it was. The control that starts this repair is on the bank in your linked accounts and is labeled "Sign in again."